**What is Anthropic actually checking against the CA I upload for an MCP tunnel? I don't see TLS anywhere on port 8080.**

It checks the inner TLS handshake. With MCP tunnels on Claude Platform (research preview), the proxy serves plain WebSocket on `:8080`, which matches what you observed. The TLS handshake happens inside that WebSocket stream, using the server certificate and key configured as `/data/tls.crt` and `/data/tls.key`. Anthropic verifies that inner handshake against the CA registered in the Claude Console.

This is the reason a tunnel needs its own CA and server certificate. In the manual Docker Compose flow you generate both with `openssl` and register the CA yourself. With programmatic access, the setup component generates them and registers the CA.